**Tracking the progress of an MCP Working Group**

To see how a Model Context Protocol (MCP) Working Group is doing, check its GitHub Discussions category, where a written update is due at the end of each January, April, July and October. Five topics are included: how deliverables are progressing, what is blocked or escalated, changes in membership, the priorities ahead, and the resources needed. The document may also be taken up in a core maintainer meeting, though that step is not required. This quarterly reporting duty comes from SEP-2149, the group governance proposal created 2025-01-15 and marked Final.